A finished artifact that already meets the bar, such as a good financial model from earlier work, is a useful starting point for someone who has no scoring criteria written down. Claude can be shown the example and asked to analyze why the content is good, and that analysis can then be reshaped into criteria. This often beats drafting with no example. What comes out is the rubric needed to define an outcome, a graded target result, in Claude Managed Agents (beta).